**Large-scale omics analysis without bioinformatics training**

Bench scientists sometimes need differential expression results, variant calls or a chromatin accessibility analysis at large scale, yet have no specialized training in bioinformatics. Researchers in that position are the stated audience of a skill that runs nf-core pipelines on sequencing data. It is called `nextflow-development`, and it ships in the Bio-Research plugin within Anthropic's knowledge-work-plugins GitHub repository.